The Claude for Government admin console lets administrators track usage in two ways, per user and per model. Anthropic, describing the product on July 7, 2026, added that automatic burndown alerts warn administrators before the balance runs low. The balance matters because Claude for Government usage is purchased in fixed increments with a hard not-to-exceed cap.